Claude Science, which you turn on in Claude, has Claude write and run three kinds of code: Python, R, and shell commands. By default that code runs in Anthropic's cloud. It can also run on your own compute, meaning your computer or a server, lab machine, or cluster that you connect. Using R in the cloud requires the setting **Use the internet while making files** (in some accounts, **Allow network egress**).